`unSubscribeWithView` is the share canvas method that a Windows app on the Zoom Video SDK calls to end a screen share subscription. The Zoom plugin's screen share guide says to call it before cleanup, because not unsubscribing can cause a crash on session leave. The app loops over its tracked share subscriptions and unsubscribes each one, as in the guide's `CleanupAllShares()`, which its sample runs from `onSessionLeave()`:

```cpp
for (auto& sub : activeSubscriptions_) {
    if (sub.isSubscribed && sub.action) {
        IZoomVideoSDKCanvas* canvas = sub.action->getShareCanvas();
        if (canvas) {
            canvas->unSubscribeWithView(mainShareWindow_);
        }
    }
}
activeSubscriptions_.clear();
```